# Worked Example: Fitting a Single-Model Defect Search Under $400

Suppose a team wants one model to search a large Python codebase on Claude Managed Agents, one session per part, and can spend $400 USD per run. Assume the job resembles Anthropic's internal defect-search benchmark (about 22 million tokens, 130 planted defects), which reports mean F1 and mean cost per run. One point is 0.01 of F1.

**Step 1: know what a cost includes.** The list cost of a Managed Agents session is its tokens, with prompt caching applied, plus session runtime. Cache duration affects the token part, because 1-hour cache writes cost more than 5-minute writes.

**Step 2: list candidates by effort level.**

| Model alone | `low` | `medium` | `high` |
| --- | --- | --- | --- |
| Claude Opus 5.5 | 0.489, $38 | 0.827, $200 | 0.850, $236 |
| Claude Fable 5.1 | 0.829, $527 | 0.839, $603 | 0.847, $716 |
| Claude Fable 5.2 | 0.866, $357 | 0.877, $378 | 0.909, $563 |

**Step 3: eliminate.** Fable 5.1 exceeds $400 at every level. Fable 5.2, measured before its release, also outscored it level for level, by 3.6, 3.8, and 6.1 points, while costing 32%, 37%, and 21% less. Fable 5.2 at `high` posted the top score but breaks the limit. Opus 5.5 at `low` is cheap, yet its score collapses.

**Step 4: choose.** Fable 5.2 at `medium` gives the best score under $400. It tolerates reduced effort well: going from `high` down to `low` cost it 4.3 points and saved 37%. All three Fable 5.2 settings beat Opus 5.5 at `medium` and `high`, at 1.5 to 2.8 times the price. A team with a tighter limit could take Opus 5.5 at `medium`, 15% cheaper than `high` and 2.3 points lower.